**Someone told me `Ctrl+T` turns off the coloring of code blocks in Claude Code, but when I press it I get a to-do checklist. What am I missing?**

The key does different things depending on where you press it. `Ctrl+T` toggles syntax highlighting only inside the `/theme` picker menu. What you saw is its general function, which shows or hides Claude's task checklist in the status area.

To change the coloring, run `/theme`, and press `Ctrl+T` while the picker is open. That toggle controls whether code in Claude's responses is displayed with syntax coloring.